**Avoiding malware, phishing and counterfeit websites from within Claude**

Malware, phishing attempts and counterfeit websites are three threats that one entry in the Claude marketplace on claude.com says it addresses. According to that entry, users get help avoiding all three through a set of tools offered for free, and the set can be added to Claude. The entry in question is Bitdefender, and the bundle of tools is called the Bitdefender connector.